A quarter of a full-time equivalent (0.25 FTE) is the allocation Anthropic suggests for each of three risk and compliance roles on a financial institution's AI agent project. Those roles are information security, a compliance analyst versed in FINRA/SEC regulations and AI governance, and a model risk manager with expertise in SR 11-7. Business stakeholders get larger allocations: a training lead at 0.5-1 FTE, a product owner at 1 FTE and business analysts at 1-2 FTE. The figures are resourcing suggestions from Anthropic's financial services guide to building autonomous AI agents.